**I tried to upload a plugin called `code-review-helper` and got a 409. A coworker may have uploaded one with that name already. Can I find out which plugin it clashes with?**

Check `error.details.error_code`. If it is `plugin_name_taken`, the marketplace you uploaded to already holds that name. In the Claude Enterprise Plugins API, Create Plugin (`POST /v1/organizations/plugins`) takes the Plugin's `name` from the manifest, `.claude-plugin/plugin.json`, and the name must be unique within the marketplace.

When a Plugin holds the name, its ID is in `details.plugin_id`. That field can be absent, so don't write code that depends on it. The Plugins API is for Claude Enterprise organizations only, not Claude Platform (Claude Console) organizations or those with HIPAA readiness enabled.